**Q: What kind of key do I need to list plugin marketplaces with the Claude API?**

`GET /v1/organizations/plugin_marketplaces` accepts two types of credential:

- An Admin API key that has either the `read:plugins` scope or the `read:org_audit` scope.
- A Compliance Access Key that has the `read:compliance_org_data` scope.

The second option carries a condition. `read:compliance_org_data` is honored only while the Compliance API is enabled, so a Compliance Access Key with that scope won't work for this call when the Compliance API is off.

Having the right key isn't sufficient alone. The organization must also be a Claude Enterprise organization, because the Plugins API isn't offered to Claude Platform (Claude Console) organizations or to those with HIPAA readiness enabled.